Running project threads on a user's own computer doesn't work out of the box in Claude Team or Enterprise organizations, because the setting it depends on starts out off on both plans. Threads are the parallel pieces of work that Claude runs in the new version of projects, a public beta. To let them run on the user's machine, go to Organization settings > Claude Code and turn on Remote Control.